**Project agents, commands and `.mcp.json` on a Windows network share**

Project agents, commands and `.mcp.json` files can be links to a network share. For Claude Code on Windows, version 2.1.354 (December 21, 2026) changed how these linked files were handled: they load once the folder is trusted. The change was specific to Windows, and it covered all three kinds of project file whenever they link to a share.